Older Claude models don't stay available indefinitely: when safer and more capable models are released, Anthropic regularly retires earlier ones. A developer whose code calls an older model through the Claude API therefore needs to know what is deprecated and which replacement to adopt. Anthropic publishes both, covering all API deprecations and their recommended replacements, on the Claude Platform page titled Model deprecations (platform.claude.com/docs/en/about-claude/model-deprecations).